According to the metrics-review skill in Anthropic's product-management plugin, a dashboard that requires scrolling to see has too many metrics. Its rule is direct: "If it does not fit on one screen, cut metrics." The skill flags two further anti-patterns. "No comparison" means raw numbers without context, such as a current value with no previous period or target. "Stale dashboards" are those whose metrics have not been updated or reviewed in months.